Team and Enterprise plans gained access to building AI-powered apps in the Claude app according to an Anthropic update dated July 31, 2025. Before that, the July 25, 2025 article "Build and share AI-powered apps with Claude" had named four plans for the beta: Free, Pro, Max, and Ultra. The capability being extended was Claude-powered artifacts, artifacts that call Claude through an API.